An IT administrator, Gareth, learns that several engineers run Claude Code on their workstations with prompts switched off. A wiki note asking them to stop has changed nothing.

Claude Code has two settings that block the permission modes involved. Setting `permissions.disableBypassPermissionsMode` to `"disable"` prevents use of `bypassPermissions`, the mode that skips permission prompts. Setting `permissions.disableAutoMode` to `"disable"` prevents use of `auto`, the mode in which a background classifier reviews actions without routine prompts.

```json
{
  "permissions": {
    "disableBypassPermissionsMode": "disable",
    "disableAutoMode": "disable"
  }
}
```

The value is the string `"disable"`. Each key governs its own mode, so Gareth can set one or both. He puts them in managed settings, where they are most useful because they can't be overridden.